**How `--beta` behaves in `ant` when creating a grant credential**

`--beta` in the `ant` CLI replaces the default beta; it doesn't add to it. That matters for workload authorization grants (beta) in self-hosted Claude Managed Agents, because creating the `wag` vault credential requires `self-hosted-2026-12-01`. The command therefore has to name both betas:

```bash
--beta managed-agents-2026-04-01,self-hosted-2026-12-01
```

Among the requests that give an agent access through a grant, credential creation is the only one that needs `self-hosted-2026-12-01`.